**Q: "Named profile" and "active profile" sound like the same thing to me. Does the Anthropic SDK treat them differently?**

They sit on opposite sides of the Workload Identity Federation environment variables in the SDK's credential order. A profile is a named configuration file.

Naming one with `ANTHROPIC_PROFILE` ranks third, ahead of the federation variables. Setting it to `staging-profile` loads `<config_dir>/configs/staging-profile.json`. Should that profile not exist, the SDK reports an error and does not move on to the next source.

The active profile ranks fifth and last, after the federation variables. The SDK finds it through `<config_dir>/active_config`, or falls back to a profile called `default`. Both kinds lose to a constructor argument, `ANTHROPIC_API_KEY` or `ANTHROPIC_AUTH_TOKEN`.